**Decision guide: what should an MCP tool's error message tell Claude to do?**

Claude can't see the code an MCP tool runs, so the error message is its only clue about a failure. Each message needs two parts: a statement of what went wrong and an instruction for what to do next. To choose the instruction, ask who can fix the problem. The examples come from an MCP server that books meeting rooms with two tools, `find_available_rooms` and `book_room`.

**Can Claude fix it?** Explain the correction. If `book_room` receives the hour 2 when it expects 14 for a 2 p.m. booking, send: "Rooms can't be booked at 2 a.m. Use a 24-hour clock, such as 14 for 2 p.m."

**Does the person using Claude have to decide?** Have Claude ask them. When the requested day is a holiday, only the staff member knows which other day would work: "The office is closed on January 1. Ask the staff member to choose another day."

**Can neither of them fix it?** Say so and give Claude something to relay. If the booking API is down, no change to the call will help: "The booking API isn't responding. Tell the staff member to try again later."

**One more check: might the failed call have changed data?** If so, the message should tell Claude not to retry the call.

In version 2 of the MCP Python SDK, the finished message goes inside `raise ToolError(...)`, which stops the tool function and sends the message to Claude.